Symbols work for both the role and the model in Claude API calls made with the Anthropic Ruby SDK. A message's `role` may be `:user` just as well as `"user"`. A model ID contains hyphens, so as a symbol it is quoted, like `:"claude-opus-5-6"`:

```ruby
anthropic = Anthropic::Client.new
anthropic.messages.create(
  max_tokens: 1024,
  messages: [{role: "user", content: "Suggest a name for a cat."}],
  model: :"claude-opus-5-6"
)
```

Code that prefers a named constant can set `model` to `Anthropic::Model::CLAUDE_OPUS_5_6` instead.